Some contract work recurs, and Claude for Legal (`anthropics/claude-for-legal`) handles it with scheduled agents instead of slash commands. Finding cancel-by and renewal deadlines in the contract register is the job of Renewal Watcher. Each week, signed agreements that deviated from the playbook are swept up by Deal Debrief, which prompts the attorney to record the context before it fades. When the deviation log shows that a clause has drifted, the proposal to update the playbook comes from Playbook Monitor. All three sit in the `commercial-legal` plugin, and a lawyer remains responsible for checking their output.